**I'm brand new to this. Tutorials keep telling me to "add my key" before my script can talk to Claude. What is that key, and where does it come from?**

They mean a Developer API key for the Claude API. It is a secret value that lets your code call Claude, and you create it yourself in the Claude Console at platform.claude.com. If you don't have an account yet, you can create one there. After signing in, open the API keys page and click **Create key**, provided your role allows key creation. Since the key is a secret, store it somewhere safe, such as a secrets manager. The SDK and the CLI pick it up from the `ANTHROPIC_API_KEY` environment variable.